**Git commands in a caching Claude Code status line script**

`git rev-parse --git-dir`, `git branch --show-current`, `git diff --cached --numstat` and `git diff --numstat` are the four commands that Claude Code's git-caching status line example runs, and only when its cache is stale (missing or older than 5 seconds). They check for a repository, return the branch, and supply lines counted as staged and modified files. In Bash:

```bash
if git rev-parse --git-dir > /dev/null 2>&1; then
    BRANCH=$(git branch --show-current 2>/dev/null)
    STAGED=$(git diff --cached --numstat 2>/dev/null | wc -l | tr -d ' ')
    MODIFIED=$(git diff --numstat 2>/dev/null | wc -l | tr -d ' ')
fi
```